**The pdf-viewer plugin has a text extraction action, but I gather it's only there so Claude can decide what to mark up. Have I got that right?**

You have. The view-pdf skill in Anthropic's anthropics/knowledge-work-plugins repository gives its `interact` tool two extraction actions. The first, `get_text`, extracts text from page ranges, with a maximum of 20 pages. The skill says to use it for reading content in order to decide what to annotate, and explicitly not for summarization, which belongs to the native Read tool. The second, `get_screenshot`, captures a page as an image, and its purpose is to let Claude verify the annotations that it has placed.